**Myrealtrip and AICX had a Code with Claude session about getting an LLM to do arithmetic. What was the example, and what went wrong?**

The example was airline refund fee calculation. According to the session's description on claude.com, Myrealtrip and AICX planned to use it as a case study of what happened when a large language model (LLM) was asked to handle the math itself. Three problems surfaced: latency, consistency and testability. The two companies said in the description that they had solved these problems and would share how during the session. The claim of having solved them is the speakers' own, made in their session description for Code with Claude.